`{"type": "user.interrupt"}` is a complete event object in Claude Managed Agents (beta). It has no `content` and no other field, unlike a `user.message` event, which carries `content`. Placed in the `events` array of a `POST` to the session's `/events` URL, it interrupts that running session. In cURL:

```bash
HEADERS=(
  -H "Content-Type: application/json"
  -H "x-api-key: $ANTHROPIC_API_KEY"
  -H "anthropic-version: 2026-10-21"
  -H "anthropic-beta: managed-agents-2026-04-01"
)

curl -X POST https://api.anthropic.com/v1/sessions/$SESSION_ID/events \
  "${HEADERS[@]}" \
  -d '{"events": [{"type": "user.interrupt"}]}'
```